**I upgraded Anthropic's Ruby SDK to v2, and that long `Type::AGENT_MESSAGE` constant for Managed Agents events no longer exists. What do I use?**

Swap in the symbol. Ruby SDK v2, for Claude API version 2026-10-21, removes the single-member enums on required fields, mostly in classes under `Anthropic::Beta`.

```ruby
# Before
event.type == Anthropic::Beta::Sessions::BetaManagedAgentsAgentMessageEvent::Type::AGENT_MESSAGE

# After
event.type == :"agent.message"
```

Building model instances gets shorter, since `type:` has a default on these classes and can be omitted:

```ruby
Anthropic::Beta::Sessions::BetaManagedAgentsTextBlock.new(text: "Hello Claude!")
```

The `type:` keyword of `client.beta.sessions.resources.add` has a default too, so you may drop it there. Requests written as hashes still need `type`.